**Which shared links survive when a Claude admin disables artifacts**

Some links stay alive and others break after an admin on a Claude Team or Enterprise plan disables the organization's artifacts. A link already shared to a legacy artifact, a live artifact, a chat file or a Cowork file continues to open, and the legacy and live artifacts themselves still run. A link created by republishing any of those as an artifact goes dead. The control behind this split is the Artifacts setting under Organization settings > Artifacts.